Daniel, a data engineer, built an MCP server that his workflow ships to PyPI. His GitHub Actions run logged in to the MCP Registry without trouble, but the final step was rejected:

```bash
./mcp-publisher publish
```

The log read "Package validation failed", and he could not tell whether to inspect his login or his code.

This error from the MCP Registry, which is in preview, directs attention to the underlying package. Daniel has two checks to make. First, he should verify that the package was successfully published to its package registry, which is PyPI for him and would be npm for a Node.js server. Second, he should confirm that the package carries the necessary verification information. The example workflow publishes the package first and the server entry afterward, so the earlier package publishing step is where Daniel begins his review.